**Using MCP over HTTP when SSE streams are hard to keep open**

Many Model Context Protocol clients and servers struggle to maintain the long-lived SSE streams that notifications need on HTTP-based transports. If notifications are the only way to learn of changes, those implementations have difficulty staying current. Making the protocol work without such streams, and leaving them as an optional optimization, was one of the reasons for adding a freshness duration to list results. That work is SEP-2549, "TTL for List Results", created on 2026-04-09 and kept as a Final historical record.